Sometimes an agent should carry on with its work, and reply to incoming messages, during the time that its tool calls are still running. The Claude Managed Agents beta offers this behavior per session. It has a consequence for the application code, because the way the client answers tool calls becomes different once the behavior is active. The feature is called async tools, and the session field that enables it is `async_tools`.